Private companies often have no earnings call data, which leaves a sales briefing without its usual basis for describing leadership's priorities. The S&P Global plugin's Sales / Business Development tear sheet handles this case with a substitution. If earnings call data can't be obtained, Strategic Priorities & Management Commentary is swapped out, and any news or announcements that the tools bring back are used instead under the title "Recent Developments".